**I'm new to the Anthropic Terraform provider and I'm reading through my Claude Tag Slack channel resource. What's inside the workspace block under `sources.reply_mode`, and what should the value look like?**

The block is `sources.reply_mode.slack_workspace` on the `anthropic_beta_claude_tag_slack_channel` resource, and it lists one field, `slack_workspace_id`. That field is a string holding the workspace's identifier, and its value starts with `slws_`. It is read-only, so you read it from the resource and do not set it in your configuration.

Slack's own workspace identifier has a different form. It begins with `T`, as in `T0123ABCD`, and appears in fields named `workspace_id`, such as the one under `sources.reply_mode.slack_grid_channel.slack`.